**Worked example: a connector for one directory group in Claude for Government**

Dana is a tenant admin who manages several organizations in Claude for Government. The analysts in one of them form a directory group and need a connector that other members don't use.

**Confirming the scope.** Dana works in the Admin Console and moves between organizations often. Before editing, she reads which organization or tenant the page says her changes apply to. Release 2026.09.03.1 put that information on every page for tenant admins who manage several organizations.

**Adding the connector.** She opens the Group configuration page for the analysts. Release 2026.08.26.1 added connector management to these pages, with two options: add a connector for one directory group, or override a connector that the group inherits. The analysts have no inherited version of this connector, so Dana adds it. Had the group inherited one that needed to differ for them, she would have overridden it. An organization owner could do the same work, because both tenant admins and organization owners can manage connectors there.

**Checking the record.** Group connector changes appear in the Compliance API feed as activity types that were new in release 2026.08.26.1, so Dana's addition shows up in that feed.

**Finding a related setting.** Dana also wants to review a setting on the Config page but remembers only roughly what it does. She types a word from its description into the search box that release 2026.08.28.1 added. The box matches on a setting's name or its description and takes her to the setting.